Link checks in Linked billing (Claude Platform OAuth, beta) reveal whether a customer has unlinked your app, something Anthropic doesn't report to you. You choose when they run:

* **On a refusal:** find why the request was refused, and check whether the customer is still linked.
* **Ahead of billing:** check when the customer starts something in your product that bills them.
* **On a schedule:** go through every customer and keep your view of who's linked current.

More frequent checks surface an unlink sooner and cost more requests.